Software development took third place with 8.7% of sampled sessions, ahead of DevOps and infrastructure (7%). Research and intelligence followed at 6.4%, then data analysis and business intelligence at 5.8%, while document processing and extraction (4.1%) and sales and revenue operations (4%) completed the top eight. These shares come from the May 2026 sample of Claude Cowork sessions analyzed in Anthropic's article "How people are using Claude Cowork."